# Code review: effort switching in a Claude API conversation (Python, Opus 5.5)

**Submitted change**

```python
effort = "high" if is_hard(turn) else "low"
history.append({"role": "user", "content": turn})
extra = {"output_config": {"effort": effort}}
```

**Comment 1: this discards the cache.** The idea of running routine turns at low effort (fewer tokens spent on thinking, text and tool calls) and paying for high effort only where needed is the right way to cut latency. The problem is that the top-level `output_config.effort` changes between requests, which invalidates cached messages. Hold the top-level value constant and put the change into the history as a system message with empty content, placed directly ahead of the user message:

```python
if is_hard(turn):
    history.append({"role": "system", "content": [], "output_config": {"effort": "high"}})
history.append({"role": "user", "content": turn})
extra = {
    "betas": ["mid-conversation-output-config-2026-07-01"],
    "output_config": {"effort": "low"},
}
```

The feature is a beta, so the `betas` entry belongs on the request.

**Comment 2: guard the thinking configuration.** Per-message effort is available on all Claude 5.5 models when they use adaptive thinking, so Opus 5.5 is covered. If this code is later pointed at Haiku 5.5 with thinking turned off, or at Sonnet 5.5 with its `between_tools` setting, the per-message form won't work. Add a check for those two cases.

**Comment 3: `is_hard` needs a real definition.** In production, something has to pick the turns that deserve higher effort. The task type is one possible signal and a classifier is another.

**Comment 4: include a measurement.** The time saved depends on how many turns are routine and how many are hard. Run our own conversations through both versions and attach the seconds and the accuracy before merging.